**Can I warn people in my own wording before they run out of budget?**

*I administer Claude Desktop behind our LLM gateway. I'd love a message like "you're at 82%" somewhere visible before the gateway cuts anyone off. Is there a spot for that?*

Use the `banner` configuration key. It places a one-line notice across the top of the Claude Desktop window, and you write the text.

To make the number personal, serve configuration per user, for example from a bootstrap server. Each person's notice can then carry their own figure, such as "You have used 82% of your monthly budget." Setting `linkUrl` on the `banner` adds a clickable HTTPS link. If you'd prefer the line to sit above the message box, a status line is the other place for your own text.